**Q: I keep seeing Tavily in the Claude marketplace. What is it, and what would I use it for?**

Tavily is a plugin in the Claude marketplace for building AI applications that need real-time web data. It draws on four Tavily APIs: search, extract, crawl and research. Once installed, it gives Claude Code real-time web intelligence through a suite of skills, and the Tavily CLI, Tavily's command-line tool, powers those skills. You would reach for it when a task in Claude Code depends on current information from the web, such as looking up recent developments on a topic, pulling content from a URL or producing a research report with citations.